The customer-escalation skill in Anthropic's customer-support plugin has Claude work through seven steps in order:

1. Understand the issue.
2. Gather context.
3. Assess business impact.
4. Determine the escalation target.
5. Structure reproduction steps, which applies to bugs.
6. Generate the escalation brief.
7. Offer next steps.

The brief produced in step six is a structured document for engineering, product, or leadership.